Seventeen tool names appear on one banking listing in the Claude marketplace. Five concern cards and card invoices, four begin with `open_finance_` for Open Finance, and three begin with `pix_` for Pix. The remaining five refer, one each, to account balance, statements, bill slips, investments and piggy banks. All 17 are listed under the PicPay plugin on claude.com.